To compare how often Claude Code edits to Python files are accepted against edits to TypeScript files, group by `language` (values like `"Python"` and `"TypeScript"`, with `"unknown"` for unrecognized extensions) and by `decision` (`"accept"` or `"reject"`). The origin of each verdict sits in `source`: `"config"`, `"hook"`, `"user_permanent"`, `"user_temporary"`, `"user_abort"` or `"user_reject"`. The tool involved sits in `tool_name`: `"Edit"`, `"Write"` or `"NotebookEdit"`. All four attributes belong to the OpenTelemetry metric `claude_code.code_edit_tool.decision`, the counter of code editing permission decisions.